**Q: Does the launch review memo give an actual verdict, or only a list of issues?**

It gives a call near the top. The default memo template in the launch-review skill of the product-legal plugin (Anthropic's claude-for-legal repository) starts with "Bottom line", a single paragraph answering whether the feature can ship and what has to happen first. One of four calls follows that paragraph:

```markdown
**Call:** [Clear to ship | Ship with conditions | Blocked pending X | Needs escalation]
```

This template applies when the team has specified no house format. The call is input to a decision made by people, since the skill says of itself that it doesn't approve the launch but informs the approval.